`cited_text` in a Claude Messages API `search_result_location` citation mirrors the blocks that were cited, so it reproduces everything when a `search_result` has just one text block. With all of the material combined into that block, there is no smaller slice to select: each citation of the result returns the complete text, whichever detail the answer relied on. A result that merges authentication rules and rate limits in one block, for example, returns both topics even for a citation supporting only the authentication statement. This text does not count toward output tokens.